A marketing operations manager runs webinars through a Zoom team at a software company. She asks a developer for a tool that shows and changes the team's general options, the options that are locked, and how webinar sign-up is configured. The developer wonders whether one permission covers all three.

It does not. According to the granular OAuth scopes reference in the partner-built Zoom plugin (anthropics/knowledge-work-plugins), each kind of Zoom group setting has its own read and update scope, a scope being the OAuth permission string for an endpoint. Each takes an `:admin` or `:master` suffix:

```
Group settings         group:read:settings               group:update:settings
Locked settings        group:read:lock_settings          group:update:lock_settings
Webinar registration   group:read:registration_settings  group:update:registration_settings
```

The full tool therefore touches six scopes. The locked-settings resource is spelled `lock_settings`, so a complete string reads `group:update:lock_settings:admin`.